**Q: Pro user here. How do I get Claude to make slides for me while I'm talking to it, and where do they end up?**

Start voice mode in a chat and say what you want, for instance: "I'm meeting a customer tomorrow. Find my notes from our last few calls and make me some slides." Carry on talking while Claude works; it reports results as the conversation goes. The finished slides open from that same chat.

Voice tasks are available on Pro, Max, Ultra, and Team plans, but not on Free or Enterprise or in Claude for Apple Watch. Tasks count toward your usage limits, so you may hit them faster than in an ordinary voice conversation.